**How much did two particular API keys consume last week?**

*Hi! Our web app and our background worker each have their own Claude API key, and I'd love a usage report covering just those two.*

Start by looking up each key's ID with the List API Keys endpoint. Then send every ID as its own `api_key_ids[]` parameter to the usage endpoint of the legacy Usage and Cost API:

```bash
curl "https://api.anthropic.com/v1/organizations/usage_report/messages?\
starting_at=2025-01-01T00:00:00Z&\
ending_at=2025-01-08T00:00:00Z&\
api_key_ids[]=apikey_01Rj2N8SVvo6BePZj99NhmiT&\
api_key_ids[]=apikey_01ABC123DEF456GHI789JKL&\
bucket_width=1d" \
  -H "anthropic-version: 2026-10-21" \
  -H "x-api-key: $ANTHROPIC_ADMIN_KEY"
```

Substitute your own IDs and dates. The request itself authenticates with Admin API credentials, here an Admin API key. This legacy endpoint supports Claude Console organizations; new integrations should go to the beta Usage and Cost Analytics API.